Before staff at an architecture firm start putting their Claude-built tools on their work laptops, the IT administrator has one question. Will those programs be able to reach everything on the machine from the first day?

They won't. The tools are Claude artifacts installed as desktop apps, a beta feature of Claude Desktop on Mac and Windows announced on November 24, 2026. On both Team and Enterprise plans, full access to the computer is off until an admin turns it on.

This holds even though the two plans differ on installing itself. On Team plans, installing is on by default, though some organizations start with it off. On Enterprise plans, installing is off until an Owner turns it on. On either plan, the apps get full computer access only after an admin enables it.